# Change request: move batch workers to 198.51.100.0/24

**System:** IP allowlist of a Claude Console organization, currently on, holding only `203.0.113.0/24`.
**Tool:** Admin API IP allowlist endpoints (beta, `anthropic-beta: admin-ip-allowlist-2026-10-22`). Each write replaces the whole list.

## Plan

1. Write a list containing both `203.0.113.0/24` and `198.51.100.0/24`.
2. Hold for about 15 minutes, then confirm that the batch workers themselves function from the new range.
3. Shift the traffic.
4. Remove `203.0.113.0/24` with a request sent from inside `198.51.100.0/24`, which stays listed.

## Acceptance test

The evidence for step 2 must come from the apps and traffic being moved. A passing call to `/v1/organizations/ip_allowlist` is not accepted, because those endpoints follow a change within seconds.

## Risks and responses

| Event | Response |
| --- | --- |
| 403 `ip_not_in_allowed_range` | The caller's address isn't listed. Use a listed address, or retry later if its range was just added. |
| 400 `ip_allowlist_cannot_remove_last_range` | A faulty template produced an empty list, which is refused while the allowlist is on. Keep a range. Emptying the list requires turning the allowlist off in settings first. |
| Timeout, 503 or automatic retry | The write might have been saved. Pause a few seconds and read the list before another attempt. |

A refused request stores nothing and needs no rollback. Resending a write that was saved alters nothing, provided no one else changed the list meanwhile.

## Record of the change

A Claude Console organization keeps no record of who changed its allowlist unless the Compliance API is set up. Ours is, so its Activity Feed should show one range added and one removed. The feed reader also runs in the old range, and step 4 could block it. Move it in step 3 and confirm that its 403 alert is active.